Three steps retrieve the rest of a multi-page list from the Claude Tag API, which is in beta for Claude Enterprise organizations. First, copy the cursor from the response exactly as received, without parsing it, editing it, or building your own. Second, resend the request with identical query parameters plus that cursor; switching `include_inherited` (stored or inherited values) gives a `400`. Third, repeat until the cursor is `null`. The cursor arrives in the JSON field `next_page` and goes out in the parameter `page`, spelled `Page` in C# and Go.